The compliance-check skill in Anthropic's Legal Productivity Plugin lists eight types of data subject request, meaning a request from an individual about their personal data. They are access (a copy of personal data), rectification (correction of inaccurate data), erasure or deletion (the "right to be forgotten"), restriction of processing, data portability (a structured, machine-readable format), objection to processing, opt-out of sale/sharing under CCPA/CPRA, and limiting the use of sensitive personal information under CPRA. Identifying the type is the first step of the skill's intake.